A site reliability engineer keeps a `rollback` skill in Claude Code that he wants to start himself, with Claude unaware that it exists. Until now he has moved the folder in and out of the project as needed.

The `skillOverrides` setting maps a skill's name to one of four values:

* `"on"`: Claude sees the skill and you can type `/name`
* `"name-only"`: Claude sees the skill by name without its description
* `"user-invocable-only"`: Claude doesn't see the skill, but you can still type `/name`
* `"off"`: Claude doesn't see the skill and `/name` is hidden from autocomplete

The third value matches his need:

```json
{
  "skillOverrides": {
    "rollback": "user-invocable-only"
  }
}
```

He can still type `/rollback`, while the skill drops out of the list Claude sees. Skills from marketplace-installed plugins aren't covered by overrides and are managed through `/plugin`.